**Q: Service accounts are org-level, and my service account key is scoped to the organization. So it can act in any workspace we have, right?**

Not automatically. An Anthropic service account (`svac_...`, a named non-human identity) does live at the organization level, but workspace access comes from membership. Every service account is a member of your organization's default workspace. For any other workspace, you have to add the service account as a member before it can act there.

An organization-scoped service account key doesn't get around this. The membership requirement covers service account keys scoped to the organization, and it also covers federated tokens from Workload Identity Federation. If your batch job needs a workspace called "analytics," for example, add its service account to that workspace first.